Key points, chapters, action items, a "scene by scene" account or an "editing breakdown" can each be requested for a video through the VideoDB plugin in the Claude marketplace. These five are the options of the plugin's command for summarizing or analyzing a video, `/summarize`. The video itself is given first, as a YouTube link, a URL or an m- id:

```
/videodb:summarize <YouTube link, URL or m- id> [key points | chapters | action items | "scene by scene" | "editing breakdown"]
```